**I'm an Owner on our Claude Team plan and we're winding the whole thing down. I assume I can request the deletion myself?**

Being an Owner is not enough for this one. A request to delete an account at the organization level must be made by the account's Primary Owner, so that person needs to send it.

The Primary Owner should reach out to Anthropic's Support team, which helps with deleting the organization's account. The same route applies to a Claude for Work account, meaning the Team and Enterprise plans, and to an organization's API account.